**Q: I'm new to Claude Code and a coworker told me to "switch to plan mode" before asking for a feature. How do I turn that on, and how can I tell it worked?**

Press Shift + Tab. That shortcut cycles through modes in Claude Code, so keep pressing it until the status bar reads "plan mode on". The status bar text is your confirmation. From that point Claude can't edit files; it reads files and runs shell commands to work out how to approach the implementation. With "plan mode on" showing, type the prompt that describes the feature you want planned.